**Q: How many write-ups of the final proof does math-olympiad produce, and who chooses between them?**

That depends on the model tier. The presentation pass of the math-olympiad skill (anthropics/claude-plugins-official) produces clean LaTeX/PDF after verification passes, and a comparator chooses among drafts. The defaults in `model_tier_defaults.md` are as follows.

Haiku writes 3 drafts and the comparator picks the cleanest. The file says Haiku's raw output is rougher, so the pass "matters MORE not less."

Sonnet writes 2 drafts and the comparator picks the cleaner one.

Opus writes 3 drafts under different instructions: "most elegant," "most elementary," and "shortest." The comparator picks the best. The file's reason for varying the instructions is that strong models can produce genuinely different styles of proof.